**Q: I was surprised the claude-quickstarts Slack bot for Claude Managed Agents never asks permission before using tools. Why is it set up like that, and can I change it?**

The bridge has no approval surface, meaning there is nowhere in Slack for a person to approve a tool call. So `agents/slack-assistant.md` sets this on the toolset:

```yaml
permission_policy: {type: always_allow}
```

A tool set to `always_ask` would idle the session with `stop_reason: requires_action`, waiting on an approval that nobody can give.

You can change it once you build an approval flow, such as a Slack button that sends `user.tool_confirmation`. With that in place, switch the risky tools back to `always_ask`.